A developer starting a new MCP tunnel integration should not build on the Claude Admin API route `POST /v1/organizations/tunnels/{tunnel_id}/certificates`, since that route is deprecated and scheduled for removal after a migration window. The recommended setup authenticates with a WIF token holding the `workspace:manage_tunnels` scope and sends `mcp-tunnels-2026-06-22` as the `anthropic-beta` header value. The path that takes those requests is `/v1/tunnels` on the Claude API.